A brewery's ordering bot runs on the Claude API, but people around it use Claude in other ways. The developer tests prompts in the Claude Console Playground, the sales staff have claude.ai seats, and the owner has a personal Max subscription. The developer's monthly summary of Anthropic staff views is titled "All Claude usage".

That title is too broad. Access Transparency generates `anthropic_access` events only for human access to content from covered surfaces. The Playground in the Claude Console is not covered. Claude for Work and Claude for Enterprise (claude.ai seats) are not covered either. The consumer plans, Claude Free, Pro, Max and Ultra, are not eligible.

Of the brewery's four uses, only the bot's Claude API traffic can produce events on the Compliance API Activity Feed. The developer retitles the summary "Claude API traffic" and lists the other three uses as outside its scope.